Linked projects on Claude Models on Google Cloud (Google managed) can all come under zero data retention (ZDR). That includes projects that your company or Anthropic links after the Platform Zero Data Retention terms are accepted. ZDR might also reach models outside your terms, and a project's data retention setting in Google Cloud might not block it. You can't undo ZDR there, and your Anthropic account team might be unable to undo it as well.